The picker in Rafael's research tool shows only some of the address patterns that a large data server offers. He notices an odd string at the end of the reply and tries to decode it as a page number.

That string is `nextCursor`, an optional field of `ListResourceTemplatesResult`, which a Model Context Protocol (MCP) server returns for `resources/templates/list` in version 2026-07-28. It is a token representing the pagination position after the last returned result, for example `"nextCursor": "next-page-cursor"`.

Two properties matter for Rafael. The token is opaque, so his client keeps it unchanged instead of parsing it. Its presence also means that more results may be available, so the `resourceTemplates` array he received should not be assumed to be the whole list. Further results are possible but not guaranteed, and since the field is optional, his code must accept replies without it.